Can an agent send an email or update a record while a Claude API response is still streaming? It should not. A tool started mid-stream runs before the loop has seen the stop reason, which breaks on purpose the normal order of checking that value first and executing afterward. Tools that change something therefore wait for the response to end. The exception, starting a tool at the `content_block_stop` event that ends its call, is reserved for tools that are read-only, and their output counts only if the response stops with `tool_use`.